A developer for a yoga studio's online classes is designing a database table and wants to know what comes back after a class meeting is created, especially the links.

The rest-api skill of the Zoom plugin, a partner-built Claude plugin in anthropics/knowledge-work-plugins, shows a sample response to `POST https://api.zoom.us/v2/users/me/meetings`. It has two identifiers, a numeric `id` and a string `uuid`, and two links:

```json
"id": 93123456789,
"uuid": "xyzAbC1234==",
"join_url": "https://zoom.us/j/93123456789",
"start_url": "https://zoom.us/s/93123456789?zak=..."
```

The `join_url` has the form `https://zoom.us/j/{id}`, while the `start_url` has the form `https://zoom.us/s/{id}?zak=...`. The sample also contains `host_id`, `topic`, `type`, `start_time`, `duration`, `timezone`, `created_at` and a `settings` object. The numeric `id` is the value that the skill's later examples put in the URL to update or fetch the meeting.